# How to limit who can use Claude Tag in Slack

Claude Tag is Claude working inside a connected Slack workspace, where people mention it in channels or message it directly. An Owner of the Claude organization can narrow the set of people allowed to invoke it. The setting has a different name and a different test on each plan.

**Open the setting**

1. Under **Claude's access**, go to the **Channels** tab.
2. Select the **Slack** row, which opens the **Slack** page.
3. Switch to the **Advanced** tab.

**Apply the restriction for your plan**

* On a Team plan, use **Restrict to your organization**. Claude then serves only people who have a Claude account in your organization. The limit holds outside Slack Connect channels, so don't count on it to control who invokes Claude inside one.
* On an Enterprise plan, use **Restrict to roles with Claude Tag access**. The test here is the member's role: it must grant the **Claude Tag in Slack** capability. A member whose role lacks that capability can't invoke Claude under this setting.

**Check the effect before you apply it**

Although you reach the setting through the **Channels** tab, its reach is wider than channels. Direct messages to Claude fall under the same restriction. On a Team plan, list the people who message Claude without a Claude account in your organization. On an Enterprise plan, confirm that each person who should keep using Claude, in a channel or a DM, holds a role with **Claude Tag in Slack**.